Claude Tag's credential rule decides which credential acts on a host when several could apply in Slack. Scopes run from broad to narrow: the organization-wide root, then the workspace, then the channel. Claude Tag uses the credential from the narrowest scope and does not fall back to one from a broader scope. Within a scope, bind one credential per host. The scope's Claude's access table, which lists what reaches it, then reads one-to-one for admins and for any security review.